**Troubleshooting entry: a self-hosted Managed Agents server can't connect securely to its mail server**

Risk detection on a self-hosted Managed Agents server sends email about flagged sessions through a mail server that you name in the `mail` settings. When that connection fails, the reason appears in the server log. The `check-mail` command prints the mail-related messages too. Match the text that you see against the entries below.

*The log has `i/o timeout`, `connection refused`, or `lookup`.* Verify the values of `mail.host` and `mail.port`. Then confirm that your Managed Agents server can reach that host and port directly.

*The log has `mail.port: 465 is a port for TLS from the first byte`.* Change `mail.port` from 465 to `587`.

*The log has `the server does not offer the upgrade`.* The upgrade in this message is STARTTLS, which moves an open connection to TLS. Point the settings at a mail server, or at a port, that offers STARTTLS.

*The log has `the certificate is not valid for the configured host`.* The value in `mail.host` doesn't match the certificate that the mail server presented. Replace it with one of the names on that certificate.

*The log has `the certificate is signed by an authority this host does not trust`.* Two fixes are possible. Use a certificate issued by an authority that your server already trusts, or set up the server to trust your own certificate authority.

Whichever entry applies, restart the Managed Agents server after you make the fix.